# Reference: how Claude Code resolves plugin path variables

A Claude Code plugin has three path variables: `${CLAUDE_PLUGIN_ROOT}` for its install directory, `${CLAUDE_PLUGIN_DATA}` for its update-surviving data directory, and `${CLAUDE_PROJECT_DIR}`, which usually holds the directory where the session was started.

## Where they apply

Substitution means that Claude Code replaces the variable in the plugin's text with the real path. It happens in:

* the content of skills, commands, and agents
* the commands of hooks and monitors
* the configurations of MCP servers and LSP servers

Export means that a process receives the variables in its environment. Claude Code exports them to hook processes, MCP processes, and LSP processes.

## How the data directory is named

The data directory is `~/.claude/plugins/data/<id>/`. Claude Code builds `<id>` from the plugin identifier by keeping letters, digits, `_`, and `-`, and writing `-` in place of every other character. The identifier `my-plugin@my-marketplace` therefore produces `my-plugin-my-marketplace`, and its data lives in `~/.claude/plugins/data/my-plugin-my-marketplace/`.

## Slash direction on Windows

| Context on Windows | Substituted path style |
| :- | :- |
| Most places | Forward slashes, such as `C:/Users/you/...` |
| An exec-form hook | Native backslashes |
| A hook that runs through PowerShell | Native backslashes |

On a Windows machine without Git Bash installed, PowerShell is the default shell, and hooks that run through it receive backslash paths.